**Is there a quick way to preview what dropping extended thinking would break, before anything gets modified?**

The `/claude-api` command can do that check. Extended thinking is the Claude API mode that uses `budget_tokens`, and adaptive thinking with `output_config.effort` replaces it on models such as Claude Opus 4.6 and Claude Sonnet 4.6. To see what would break, end the prompt with "Don't edit code.":

```text
/claude-api check what moving off extended thinking changes in this project, as https://platform.claude.com/docs/en/build-with-claude/extended-thinking/migration describes. Don't edit code.
```

When you want Claude to carry out the migration on the project, use this prompt instead:

```text
/claude-api migrate from extended thinking to adaptive thinking in this project, as https://platform.claude.com/docs/en/build-with-claude/extended-thinking/migration describes
```